A six-person startup builds its product through Claude Console and has never bought a Claude Team or Enterprise plan. The CTO, Daniel, wants engineers to log in with their company credentials, but he finds no page for identity settings in Console.

The page is missing because single sign-on (SSO) depends on a parent organization, the entity that stores SSO settings, and a Claude Console organization doesn't receive one automatically. A Console organization without a Team or Enterprise plan must contact Anthropic's Sales team to request a parent organization for the Console account. Once Anthropic creates it, the Identity settings page appears in Claude Console and Daniel can proceed with SSO setup. Verifying the company's domain comes first, since domain verification is required before SSO can be configured.